**Q: I've read plenty of account plans with bloated intros. From what I gather, the Common Room plugin keeps the summary to a few sentences and puts the basics in a table. Correct?**

A: Correct. The template in the plugin's `generate-account-plan` command sets the Executive Summary at 3-4 sentences covering four things: relationship status, key opportunity, primary risk and recommended priority. Directly below it, the Account Overview is a two-column table of fields and values with seven rows:

```
| Field | Value |
|---|---|
| Industry | ... |
| Size | ... |
| Domain | ... |
| CRM Owner | ... |
| Opp Stage | ... |
| ARR | ... |
| Scores | ... |
```